A team that reaches Claude through Microsoft Foundry, through Claude Platform on AWS, or through Amazon Bedrock (bedrock-runtime included) can receive several tool calls in one response as a stable feature. The same holds for both the Anthropic managed and the Google managed variants of Claude Models on Google Cloud, and for the Claude API itself. The capability shared across these platforms is called parallel tool use.